**Explaining programmatic tool calling to a non-technical teammate tomorrow. Got a before-and-after story?**

Take a budget review covering 20 employees. Before, with traditional tool use, the job takes 20 separate round trips through the model, and thousands of expense line items pile into its context along the way. After, with programmatic tool calling on the Claude API, Claude writes a single script that runs in a code execution container, performs all 20 lookups, filters the results and returns only the employees who went over their limits. The material Claude has to reason over shrinks from hundreds of kilobytes to a few lines.

For your engineers: it needs the code execution tool at version `code_execution_20260120` or later and a supported model such as claude-opus-5-6.